An agent that Kwame wrote to reconcile a film studio's equipment rentals works well for the first few turns. On longer jobs it runs short of room for the material it has gathered, and the cost climbs past what the production budget allows.

Kwame has met the context window, which bounds what Claude can see. On the Claude Platform, the remedy is context management: patterns that keep a long-running agent inside the window and affordable past turn ten. They target both of his symptoms, the lack of room and the rising cost.

The Claude Academy course Claude Platform 101 teaches four context-management patterns in its middle part, after explaining from first principles how the context window works. Most lessons in the course include a code demo that Kwame can adapt for his own project.